1080p and 4K are the sizes given as examples of how large a raw screen-share frame can be in the Zoom Video SDK. An app that takes such frames in `onRawDataFrameReceived(YUVRawDataI420* data)` has two recommended ways to cope: make the processing efficient, or place the frames in a queue and handle them asynchronously. That caution comes from the Video SDK screen-share subscription guide for Windows included with the Zoom plugin in anthropics/knowledge-work-plugins.